**Log out of all devices** is an action that users can click on claude.ai, and it can affect apps that use Sign in with Claude (beta). After a user clicks it, an app's token refresh for that user can fail with `invalid_grant`. The app handles this like any other `invalid_grant` on refresh: it treats the user as signed out and sends them to sign in again with offline access, the approval that lets an app keep its access.